Finding the author of a memory's latest change takes one extra step: follow `memory_version_id` to the memory version it references and read `created_by` there. The timing is available on the memory directly, as RFC 3339 values for the creation time and the time of the last change. In the Anthropic Terraform provider, these are the read-only `created_at` and `updated_at` attributes of `anthropic_beta_bedrock_memory`.